**Q: I'm poking around Anthropic's knowledge-work-plugins repo on GitHub. Does the Zoom plugin have anything for people embedding Contact Center in an iPhone app?**

Yes. The partner-built Zoom plugin, a Claude plugin for planning, building and debugging Zoom integrations, has a contact-center skill with an iOS SDK lifecycle reference for the Zoom Contact Center SDK. The file is at `partner-built/zoom-plugin/skills/contact-center/ios/concepts/sdk-lifecycle.md`.

It covers five topics: context initialization, service initialization, lifecycle bridging (forwarding the app delegate's callbacks to the SDK), the rejoin flow and cleanup. Each topic is a short list of steps or method names, running from creating a `ZoomCCContext` at the start to calling `endChat`, `endVideo` or `endScheduledCallback` to close an engagement.